# Choosing a Skill Version Endpoint: A Decision Guide for the Claude Platform's Beta Skills API

The Skill Versions API, a beta part of the Claude platform documented at platform.claude.com/docs/en/api/beta/skills/versions, offers five operations under `/v1/skills/{skill_id}/versions`: Create Skill Version, List Skill Versions, Download Skill Version Content, Get Skill Version and Delete Skill Version. In these paths `{skill_id}` identifies a skill and `{version}` identifies one of its versions. The questions below sort out four of the five.

**Is the goal to add a version to a skill?** Create Skill Version does this, with `POST /v1/skills/{skill_id}/versions`. It is the only one of the five operations that uses `POST`.

**Is the goal to retrieve one version?** Get Skill Version fits, and it is called as `GET /v1/skills/{skill_id}/versions/{version}`.

**Is a zip file wanted?** The operation that delivers a skill version's content as a zip archive is Download Skill Version Content, at `GET /v1/skills/{skill_id}/versions/{version}/content`. It shares its method with Get Skill Version, and the trailing `/content` segment is what distinguishes the two paths.

**Should a version be removed?** Delete Skill Version handles removal through `DELETE /v1/skills/{skill_id}/versions/{version}`. That path is the same one Get Skill Version uses, so the method alone decides whether the version is retrieved or deleted.